# Troubleshooting: an organization plugin in Claude Code is missing or "not loaded"

These entries cover a plugin that a Team or Enterprise organization rolled out through claude.ai organization settings, Claude Code managed settings, or both.

**First checks.** On the developer's machine, start Claude Code and run `/plugin`. After a successful rollout it lists the marketplace (the repository that lists the plugin) and the plugin itself. To check the account side, have a member open **Customize > Plugins** in claude.ai, which some sidebars show as **Plugins**.

**The plugin appears in claude.ai but not in the terminal.** A plugin on a member's account reaches a terminal session as a synced plugin when the member signs in with their claude.ai account on Claude Code v2.1.273 or later. Check both the sign-in and the version. If this developer's sessions don't sync from a claude.ai account, deliver the plugin through managed settings.

**Managed settings arrived, but a private marketplace isn't fetched.** On this route every machine fetches the marketplace on its own. For a private Git repository, it relies on the Git credentials already present on that machine, so check that those credentials can read the repository.

**Claude Code reports the synced copy as not loaded.** This is expected when a developer receives the same plugin from both routes. Only one plugin per name loads. The copy installed by managed settings is the one Claude Code uses, and the copy synced from claude.ai is reported as not loaded.